Videos on slides can be played in Claude Desktop 20.3155.0 or later on third-party (3P), with `artifactsEnabled` set to `true`. For playback, the perimeter firewall must let devices reach `www.youtube-nocookie.com`, `player.vimeo.com`, `www.loom.com`, and `drive.google.com`. Devices also need the hosts from which each of these sites serves its videos. Those video hosts are chosen by the sites themselves, and Anthropic has no list of them.